**New to this. When I regenerate a signing secret for an organization webhook in the Claude API, how do I tell it which webhook I mean?**

You identify it in the URL. The call has a single path parameter, `webhook_endpoint_id`, which is a string containing the ID of the webhook endpoint and can be at most 2048 characters long. Substitute the ID for the placeholder:

```
POST /v1/organizations/webhooks/{webhook_endpoint_id}/regenerate_signing_secret
```

In a shell script, you might keep the ID in a variable and write `$WEBHOOK_ENDPOINT_ID` in that position. Be sure it is the endpoint you intend, since its current secret stops working right away. This is a beta feature, so include `anthropic-beta: webhooks-2026-10-07` on the request.